Moving the send into your own application is the fix when a message to a Claude Managed Agents (beta) session with async tools is refused because of its credential. The refusal can be a 403 or a 400, so error handling should expect either. Two kinds of credential cause it on a `user.message` event: one limited to a single session, and one that Anthropic issued to the agent's environment.